The error "Vector database file not found. Use load_data to create a new database." means no pickle file exists yet at the contextual vector store's path. The fix is to run `load_data` on the dataset, which creates the database. That file is normally written by `save_db` and holds embeddings, metadata and a JSON-encoded query cache. The `ValueError` originates in `ContextualVectorDB.load_db`, Python code from the Claude Cookbook's contextual retrieval guide of September 13, 2024:

```python
if not os.path.exists(self.db_path):
    raise ValueError(
        "Vector database file not found. Use load_data to create a new database."
    )
with open(self.db_path, "rb") as file:
    data = pickle.load(file)
self.query_cache = json.loads(data["query_cache"])
```